**Expires**, **Linked account** and **Scope** are the three settings you choose when creating a Developer API key in the Claude Console. **Expires** sets how long the key lasts. **Linked account** sets who the key acts as. **Scope** sets the workspace the key works in. Alongside these settings, you give the key a name. The finished key is the secret your code uses to call the Claude API.